**Does every Claude Enterprise customer get project tags by API once an owner opts in?**

*My rollout checklist has "owner joins the beta" as step one, and I told my manager that anyone on Enterprise can do it.*

Both assumptions need correcting. The Admin API for project tags, which sets labels such as `cost_code` on claude.ai projects, is in beta with no opt-in step: an eligible Claude Enterprise organization already has access, with nothing to turn on. Access is limited to eligible organizations, though, so being on Claude Enterprise doesn't settle the question. Replace step one with an eligibility check against the Claude Help Center article "Track spend by cost code with project tags". An owner does have a different setup task, which is creating the tag key (the category you report on) on the tags page in claude.ai.